**Q: I'm new to tool use with Claude. If one of my tools is still running and the model has nothing else to do, is there a way for it to say "I'll hold on until that finishes"?**

Yes. The Claude beta Messages API has a wait tool for this case, defined by the type `BetaWaitTool20261101`. The model calls it when it has nothing to do until a running tool call has a result. `BetaWaitTool20261101` is one of the member types of `BetaToolUnion`, the union of tool definitions that also contains the custom `BetaTool`, the bash tools and the web search tools. You declare it in the request's `tools`, and a call to it appears as a `wait` call. The API does not pause after that call, so your code decides when to send the next request.